Anthropic's inventory agent tutorial for Claude Platform, titled "Build an agent that thinks across tool calls," produces a small program that answers questions about a shop's stock. The agent has a single tool, `get_record`, which fetches a product or supplier record by ID. It reasons between tool calls and keeps that reasoning from one turn to the next. You need two things before starting: the SDK for your language and a credential for the Claude API. The records in the tutorial are made up, and its sample thinking and answer text are illustrations.